A platform engineer upgrades an older internal service built on the Anthropic SDK for TypeScript and meets two leftovers that behave differently. One old name is flagged as outdated yet still works, while one old option now stops with an error.

The name is `toolUseBlock`. The SDK keeps it as a `@deprecated` alias for `toolUse`, so her existing references continue to work, and she can switch them over to `toolUse`.

The option is `unrestrictedPaths` on the environment worker, and it throws when it is passed. The CLAUDE.md of the anthropic-sdk-typescript repository explains why: the option's old behavior can't be honored at all. To clear the error, she has to stop passing `unrestrictedPaths` to the environment worker.